**What does a multi-passage search result look like in JSON?**

*New to this. Could someone show me the exact shape for sending Claude a retrieved doc in pieces that it can cite separately?*

In the Claude Messages API, use a `search_result` block and list each piece as a text block in `content`:

```json
{
  "type": "search_result",
  "source": "https://docs.company.com/api-guide",
  "title": "API Documentation",
  "content": [
    {"type": "text", "text": "Authentication: All API requests require an API key."},
    {"type": "text", "text": "Rate Limits: The API allows 1000 requests per hour per key."},
    {"type": "text", "text": "Error Handling: The API returns standard HTTP status codes."}
  ],
  "citations": {"enabled": true}
}
```

`source`, `title` and `content` are required. `citations` is optional and off by default, so enable it explicitly. All search results in a request must share the same citation setting, because mixing enabled and disabled ones causes an error. Send the block in a user message or inside a tool result.